**Q: I never touched safe area insets and my inline MCP App looked fine on mobile. Then I set `prefersBorder` to `false` and now my content runs right to the edges. What changed?**

The bordered card was covering for you. In Claude's bordered mode, which is the mobile default when `_meta.ui.prefersBorder` isn't set, the card has built-in padding that absorbs most of the safe area insets. Borderless mode has no host padding, and your content extends edge-to-edge.

That makes honoring `safeAreaInsets` essential. Read the pixel values from `hostContext.safeAreaInsets.{top, right, bottom, left}` and apply them as padding on the root container, or as `scroll-padding` on scroll-snap containers, so interactive elements stay where users can reach them.